To fetch a Claude Enterprise organization's daily activity up to the newest day that has data, send a start date and no end date:

```
GET /v1/organizations/analytics/summaries?starting_date=2026-01-01
```

The end of the range then falls one day after the most recent available day, and because the end is exclusive, that newest day is the last entry. An explicit end must be a UTC YYYY-MM-DD date no later than today, and a range cannot exceed 366 days. These rules describe `ending_date` on Get Activity Summaries in the Claude API, which requires a `read:analytics` key.